The `supplier-selection` skill is a SKILL.md file stored at `agent-decomposition/.claude/skills/supplier-selection/` in Anthropic's GitHub repository anthropics/cwc-workshops. It is part of StockPilot, Workshop W5 of Code with Claude 2026, in which participants decompose an inventory-management agent for an outdoor-gear retailer. The README for the workshop labels its contents as workshop materials that are not maintained and do not accept contributions.